An administrator allowing the Claude Console for Claude Models on Google Cloud (Anthropic managed) can confine the app to an explicit list of scopes. That list must contain `https://www.googleapis.com/auth/claude.api`, `openid`, and `email`, the last of which also appears as `https://www.googleapis.com/auth/userinfo.email`. In the Google Admin console, the **Access to Google data** choice that works this way is **Specific Google data**.